# Worked Example: Checking a Proposed AI Practice with policy-monitor

A legal team using the ai-governance-legal plugin from Anthropic's claude-for-legal repository is asked about a plan to have AI flag expense reports. Counsel passes the plan to the policy-monitor skill as a direct query:

```
/ai-governance-legal:policy-monitor "We want to use AI to automatically flag expense reports for review"
```

**Loading state.** The skill directs Claude to `~/.claude/plugins/config/claude-for-legal/ai-governance-legal/CLAUDE.md`. From `## AI policy commitments` it takes the commitments extracted from the published policy. From `## Use case registry` it takes the approved, conditional and never use cases. The `## Outputs` section supplies the outputs folder path, the location of the AI policy document and the last sweep date.

**Reading the real policy.** Claude is also told to open the actual AI or acceptable use policy document at the path given in `## Outputs`. The commitments in the config file are only a summary, and the actual document is authoritative when suggesting edits.

**Diffing the proposal.** The expense-report plan is compared with the current policy on six points:

1. use case coverage
2. automation level
3. affected parties
4. disclosure
5. vendor data use
6. oversight

**Reporting.** The result states what the policy covers, what is missing and what conflicts. Each gap comes with suggested language, and the report adds a registry entry if needed and a timing recommendation.

**A variation.** Suppose the team's `## Outputs` section still contains `[PLACEHOLDER]`. The skill then says outputs aren't configured yet, but it can still run this direct-query check against the current AI policy. Enabling the crawl sweep of saved outputs is different: the team must run `/ai-governance-legal:cold-start-interview` and provide the outputs folder path.